The Orion by Gravity plugin for Claude has three artifact tools: `list_artifacts`, `get_artifact` and `delete_artifact`. Its Claude marketplace listing also shows five further tools, named `list_projects`, `search_wiki`, `list_users`, `list_recommendations` and `get_company`. Going by their names, these five deal with projects, a wiki, users, recommendations and the company.